**Seeding rule in the claude-for-msft-365-install `verify` skill**

The `verify` skill of Anthropic's claude-for-msft-365-install plugin sets a minimum for the dummy data in its test sandbox, a fake `$HOME` directory. The sandbox should hold at least two add-in IDs across two Office apps, written in mixed upper and lowercase. According to the skill, both properties have caught real bugs. One was a cross-app blast radius. The other was a case-sensitive glob that reported "already clear" and sent admins to a folder-wide wipe.